Searching the output for the word "deployed" was how a ferry-timetable app's developer decided that his release agent was done. The check is fragile, because the agent's wording changes between runs.

His program is the Python tutorial client for async tools in Claude Managed Agents, the beta (header `managed-agents-2026-04-01`) in which a client messages an agent while a slow custom tool runs. It already prints a clear marker, and the place to look is the final line of output:

```text
Session idle: end_turn
```

That line means that the turn has ended. It comes from the handler for the `session.status_idle` event, which prints the stop reason and leaves the loop:

```python
case "session.status_idle":
    if event.stop_reason.type != "requires_action":
        print(f"Session idle: {event.stop_reason.type}")
        break
```

He should compare the whole line, since a different stop reason can appear in place of `end_turn`.